# Timeline of a Description Optimization in skill-creator

The skill-creator skill, published in Anthropic's claude-plugins-official repository, lays out a sequence for Claude to follow when tuning a skill's description.

**After the skill is created or improved.** Claude offers to optimize the description for better triggering accuracy. Skill-creator treats the description field in the SKILL.md frontmatter as the primary mechanism that determines whether Claude invokes the skill.

**Step 1: queries are written.** Claude creates 20 trigger eval queries, a mix of prompts that should and should not trigger the skill, and saves them as JSON.

**Step 2: the user reviews them.** Claude fills in the template `assets/eval_review.html`, which has three placeholders. `__SKILL_NAME_PLACEHOLDER__` receives the skill's name, and `__SKILL_DESCRIPTION_PLACEHOLDER__` receives the description as it currently stands. `__EVAL_DATA_PLACEHOLDER__` receives the JSON array of eval items, left unquoted since it forms a JavaScript variable assignment. The completed page is written to a temp location such as `/tmp/eval_review_<skill-name>.html` and opened for the user.

**Step 3: the loop runs.** The `scripts.run_loop` script holds out 40% of the eval set as a test portion and uses the other 60% as train. The existing description is measured first, with every query run 3 times for a reliable trigger rate. Claude is then called to propose improvements based on the failures, and each proposal is scored on train and test alike. This repeats for up to 5 iterations.

**Step 4: the result is applied.** Claude takes `best_description` from the script's JSON output, updates the SKILL.md frontmatter, shows the user the before and after, and reports the scores.